A machine marked "provisional" on the daily floor map has figures that depend on a normalization not yet approved, and the report's tables mark it the same way. An availability figure over 100% is also left visible, shown unclamped in the cell, and the machine's fill is set by its OEE (overall equipment effectiveness) rather than by that availability. Both rules are inherited by the floor schematic from the rest of `daily-production-report`, a skill in the Claude for Manufacturing plugin.